On his second week at a help desk, a new agent receives a ticket asking about single sign-on and has no idea where to look. His team uses Anthropic's customer-support plugin, which includes the customer-research skill. Its usage is:

```
/customer-research <question or topic>
```

He puts the customer's question after the command:

```
/customer-research Does our product support SSO with Okta?
```

The skill's description names four occasions for using it: when a customer asks something that needs looking up, when investigating whether a bug has been reported before, when checking what was previously told to a specific account, and when gathering background before drafting a response. His ticket is the first kind. The same command would serve him later for a suspected repeat bug or an account's history.